**Safety Cases API: repeated 503 on a message read**

A 503 error that keeps coming back on a message read (a Safety Cases API request to read a flagged message) is a reason to check the workspace's customer-managed key, if it has one. Should the message remain unreadable, investigate it another way. On Claude Platform on AWS, a message you sent before the workspace started using its safety data bucket can keep returning this error.